A consultant working from a remote site with a poor connection wants Claude's API timeout raised to half an hour. She uses Claude Desktop's Code tab on her own laptop, and entering a larger number in her settings file changed nothing.

Desktop sets `API_TIMEOUT_MS` itself. A local session, meaning one that runs on your machine, gets `900000`, which is 15 minutes, and Claude Code ignores a value for that variable set in a settings file.

A longer timeout calls for the Claude Code CLI, the terminal version of Claude Code. She installs the CLI, sets the variable in her shell, and runs `claude` in her terminal:

```bash
export API_TIMEOUT_MS=1800000
claude
```

The value `1800000` is 30 minutes, twice what a Desktop local session gets.